A recipe app has a text field where cooks type requests to Claude, and the developer wraps every request in a long system prompt. He figures that since he wrote most of the words Claude reads, he controls the instructions.

For classifying an offering as promptable (open-ended instructions and output) or non-promptable (one or both reliably limited), the instructions here are open-ended. End customers, meaning the app's own users, can type their own requests, and adding a system prompt doesn't alter that.

Instructions count as limited when end customers click a button, pick an option, or supply content, and only the developer writes the instructions. An enforced redesign with a "Halve this recipe" button and a dropdown of cuisines would meet that description. The result matters when offering Enterprise Frontier Safeguards (EFS) or, on certain models, zero data retention (ZDR).